Tool use is the Claude API mechanism for carrying out actions with side effects. Sending an email, writing a file and updating a record are examples of such actions. The model can describe any of them in prose, but it never runs anything on its own, so only a tool can perform them. Claude emits a structured request, and code outside the model executes the operation and returns the result to the conversation.